While tagging a Google Cloud KMS key for Claude, the developer of a community-garden planner typed the Anthropic organization ID in capital letters and set the tag's value to `yes`. Claude's check of the key now fails.

Customer-managed encryption keys (CMEK) on Google Cloud KMS need one exact label, called the organization label. Its name is `anthropic-org-<ORGANIZATION_UUID>` and its value is `true`. The placeholder stands for the Anthropic organization ID, which is the UUID without the `org_` prefix, written in lowercase. A key that lacks this label does not pass verification.

The developer copies the ID from the Organization settings page in the Claude Console, lowercases it, and sets the label correctly:

```bash
gcloud kms keys update <your-key-name> \
  --project=<your-project-id> \
  --location=<region> \
  --keyring=<your-keyring-name> \
  --update-labels=anthropic-org-<ORGANIZATION_UUID>=true
```